To continue a cloud session locally, a developer working with a GitHub Enterprise Server (GHES) repository first moves into a local checkout of that same repository. Claude Code checks for this match, and the session history is loaded only after the check. The feature that moves the session from the cloud to the terminal is called teleport, and it is run as `claude --teleport`. GHES support in Claude Code requires a Team or Enterprise plan.